The volunteer who organizes a community garden wants a page where members can sign up for watering shifts. He can explain exactly what it should do, but he has never written code and doesn't know how a program ends up reachable on the internet.

According to Floot's listing in the Claude marketplace, his part is the description. He tells Claude what he wants, Claude writes the code in a Floot project, and Claude puts the result online as a web app at its own address. Floot is a plugin for building and hosting websites and mobile apps, and it supplies the project where the code lives. For the organizer, that means writing out the shifts and the sign-up rules in plain words, and then giving members the address of the finished web app.